The address app.tiniest.cloud is the service that one Claude plugin's connector reaches. That connector comes packaged with two further components, one named tiny and one named tiny-design, for three included items in total. Together they form the Tiniest Cloud plugin, which is offered in the Claude marketplace on claude.com for building apps, websites, dashboards and reports and putting them online.